**When reading is most of the bill**

Checking twenty facts against authoritative sources sounds like a small job, yet it means feeding hundreds of thousands of tokens of web content into a model. Only a little of the work is judgment, and the rest is mechanical reading. If a single frontier model does both, the reading charge outweighs everything else on the bill. This imbalance is the reason for the orchestrator pattern on Claude Managed Agents (beta), where a frontier model keeps the planning and synthesis and hands the token-heavy reading to cheap worker models.